**"Core functionality failure" in the MCP SDK `P0` definition**

A core functionality failure, as used for the `P0` priority label in Model Context Protocol (MCP) SDK repositories, is a failure that prevents basic MCP operations. Those operations are connection establishment, message exchange, and use of the core primitives, which are tools, resources and prompts. It is one of two grounds for `P0`; the other is a security vulnerability with a CVSS score of 7.0 or higher (High or Critical severity).